**Looking for the cloud where it isn't beta**

A laundromat chain's developer is preparing a slide on hosting the agent that schedules machine repairs. Her draft has a column headed "release stage," and she hopes that picking the right cloud will let her write something other than "beta."

For Claude Managed Agents, the product that replaces a hand-written agent loop with managed infrastructure, the column reads the same in every row:

| Platform | Status |
| --- | --- |
| Claude API | beta |
| Amazon Bedrock | beta |
| Claude Platform on AWS | beta |
| Claude Models on Google Cloud (Anthropic managed) | beta |

The beta header is `managed-agents-2026-04-01`. Release stage therefore cannot decide her choice among the four. One difference does deserve a footnote on the slide: on Amazon Bedrock, parts of the general migration guidance do not apply as written, so the Bedrock-specific Managed Agents guidance should be read first.